To tell which endpoint-specific error a failed spend limit report produced, a client reads the response body, opens the `error` object, then its `details` object, and takes the `error_code` value inside. The full path is `error.details.error_code`. This is how the Claude API's beta List Effective Spend Limits method (`GET /v1/organizations/spend_limits/effective`, available to Claude Enterprise organizations and not to Claude Console organizations) delivers its own code. The value to compare against there is `organization_type_not_supported`, which the method sends with status 400.